At a shipping company with mandatory single sign-on, Gareth wants an unattended job to use a token that belongs to the company and not to one employee. He also wonders if an admin setting changes how that token must be sent.

The README of the Sentry triage quickstart for Claude Managed Agents (anthropics/claude-quickstarts) covers both points. The standard answer for unattended automation in SSO-enforced Sentry organizations is an organization-issued token, either an org auth token or an internal integration token, which is not tied to a user's session. Sentry's hosted MCP server accepts those tokens in one form only:

```
Authorization: Sentry-Bearer <token>
```

No setting will change it for Gareth. The scheme name is a fixed property of `mcp.sentry.dev`, the same for every organization, and not something an org configures. The Managed Agents vault cannot send it, since it presents MCP credentials only as `Bearer`.